# Decision guide: choosing a sales skill in the Claude Small Business plugin

Sales work in the Claude Small Business plugin (Pro, Max, Ultra, Team or Enterprise plans; web or desktop app) is split among skills, each a set of instructions for one task. Some commands run several skills in sequence. Start from where the customer stands.

**You have leads and need to know whom to phone.** Choose `/call-list`, which picks the top leads to call today by running `lead-triage`. That skill scores leads on engagement, fit and urgency and writes a call card with talking points for the best of them. Both use Apollo, Clay, Gmail, Google Calendar and HubSpot.

**You need more names.** For the list alone, `lead-finder` finds prospects that resemble your best customers and identifies the right contact at each. For the whole job, `/grow-pipeline` finds prospects, writes outreach in your voice and logs every touch in your CRM by running `lead-finder`, `outreach-composer` and `crm-autopilot`.

**You know the prospect and only need the email.** Use `outreach-composer`, which writes outreach and follow-ups that sound like you, personalized per prospect. It uses Apollo or Clay, Gmail or Microsoft 365, HubSpot and Intuit Mailchimp.

**Inquiries are arriving on their own.** The `speed-to-lead` skill responds fast with a reply and real meeting times, and flags hot leads. For nights and weekends with CRM updates, the `/speed-to-lead` command runs `speed-to-lead`, `outreach-composer` and `crm-autopilot`.

**Past buyers have stopped ordering.** Pick `/reactivate`. It finds those customers and drafts a personal win-back message for each, running `review-reputation`, `outreach-composer` and `crm-autopilot`.